**New to tool use: my `quantity` field should be a number, but Claude sent text. What do I change?**

On the Claude API, a tool call with the wrong parameter types most likely traces back to an ambiguous schema. The schema is the part of your tool definition that describes the inputs. You have two fixes to choose from.

The first is to turn on strict mode by adding `strict: true` to the tool definition. This option has a condition: your schema has to be within the subset that strict mode supports, so confirm that before you rely on it.

The second is to add `input_examples`, which are sample inputs for the tool. An example in which `quantity` is `3` shows the type you expect. Use this route when your schema falls outside the supported subset.